First-pass model reviews that typically needed a vice president's (VP's) oversight were completed in minutes at one investment banking team, according to Anthropic's case study. The team used Crunched, a Claude-based AI Excel analyst that customers place between analysts and VPs as a review layer. It scans Excel models of any size for linking mistakes, flaws in logic and methodology errors specific to finance, which cuts iteration cycles and leaves VPs more confident in what analysts hand over.